**Providers that support Claude Code fast mode**

Fast mode, Claude Code's high-speed configuration for supported models, is offered through the Anthropic Console API, on Claude subscription plans by way of usage credits, and on Google Cloud. Google Cloud has its own conditions, set separately for Agent Platform and for Claude Models on Google Cloud (Anthropic managed). Amazon Bedrock, Microsoft Foundry, and Claude Platform on AWS do not offer it, and `/fast` on those providers reports "Fast mode is not available on this provider".